**`append()` and `load()` in `RedisSessionStore`**

`append()` in the reference `RedisSessionStore` of the Claude Agent SDK for TypeScript issues an `RPUSH` together with an index update, and both go inside a single `MULTI`. Its counterpart `load()` reads the transcript list with `LRANGE 0 -1`. These lists are unbounded, so anyone who needs a TTL implements it with `EXPIRE` in a subclass. The adapter is reference code for copying into a project and is not maintained as production code.